If an organization processes protected health information (PHI), agreeing to the terms will not unlock access for it, whether it runs on Claude Platform, Claude Platform on AWS, or Claude Models on Google Cloud (Anthropic managed). Having signed a Business Associate Agreement (BAA) with Anthropic leaves that outcome unchanged. Separately, any organization where HIPAA readiness is switched on is ineligible. These are limits of Enterprise Frontier Safeguards (EFS), which Anthropic offers in beta.